**Hundreds of turns in, and the agent still responds**

A coding task on Claude Managed Agents can pile up history until the session nears the maximum context. The interaction continues anyway, because the API condenses that history automatically; the feature responsible is built-in context compaction. The same growing history contains tokens that repeat over the session, and these are cached so that they cost less and process faster. That second feature is built-in prompt caching.